**Which endpoints get a smaller size limit on Google Cloud?**

Messages and Token Counting are the two request types whose maximum size is lower when they go through Claude Models on Google Cloud (Anthropic managed) than when they go to the Claude API directly. The format of those requests stays the same. Code that builds the body, sets `anthropic-version` or `anthropic-beta`, reads a stream or parses the response needs no changes for this offering.